**With the Claude Code sandbox on, is the network simply cut off? My builds need to pull from a package registry.**

No, the network isn't cut off. Under Bash sandboxing, Claude Code checks the websites and servers that a shell command connects to, and your permissions decide what happens with one you haven't allowed, such as a package registry.

In the Manual permission mode, Claude Code asks you by default before the command connects. In `bypassPermissions` mode, the command can connect with no prompt, so an unfamiliar host can be reached without your seeing a request. You can also allow the websites your work needs as part of setting up sandboxing.